**Who changed a Claude Code policy, from where, and from what to what**

To find out which account altered an organization's centrally delivered Claude Code configuration, which device it used, what kind of action took place, and how the values before and after compare, look at the audit events for server-managed settings. Each one references the old and new values alongside the acting account, the device and the action type. Server-managed settings are offered on Claude for Teams and Claude for Enterprise.